Two veterinary nurses agreed to try the new Claude-account login on a clinic's vaccination-reminder app. The developer gets in without trouble, but the nurses can't, even though they work down the hall.

Being a colleague grants no access. An OAuth app for Sign in with Claude (a beta service) starts in testing, where only its test users can sign in, and the person who created the app is already one of them. To add the nurses in the Claude Console:

1. Open the app's **Settings** tab and find **Test users**.
2. Enter each nurse's Claude account email address and click **Add**.
3. Click **Save changes**.

The list holds up to 10 people. Each address must match the account's address exactly, although letter case doesn't matter.